"Is any of this running on my machine?" asks Yusuf, a graduate student in linguistics. He wants Claude to phone him while he is away in the library stacks, and he likes to know where software runs before he adds it.

He is looking at /call Me, a Claude marketplace plugin that lets Claude call or text an iPhone or Android phone and brings the spoken or typed reply back into the session. The plugin's list of included parts has an entry named Callme, labeled "Runs on your computer." So part of the plugin does run locally: the Callme component runs on Yusuf's own computer.

Callme, written as one word, is a different entry from call-me, the hyphenated part that places calls or texts and handles replies. The plugin also needs the /call-me app.